**What state should a nightly chat export save between runs?**

*I was going to store the run's timestamp and insert whatever comes back as new rows.*

Save the cursor. Walk the organization-wide Compliance API chat list (Claude Enterprise) with `order_by=updated_at`, persist the final page's `last_id`, and start the next run by sending it as `after_id`.

Blind inserts will create duplicates, because older chats come back. A chat reappears ahead of your saved cursor when it gets a new message, is moved into or out of a project, or is deleted in claude.ai. Process results idempotently, keyed by chat `id`, so that handling a chat twice does no harm. Other edits, a rename for example, are not guaranteed to make a chat reappear.